When a platform serves some customers who qualify for zero data retention (ZDR) and some who don't, the two groups' requests to covered models must travel separately. On the Claude API, Claude Platform on AWS, and Claude Models on Google Cloud (Anthropic managed), an organization admin handles this by creating a workspace per group and enabling 30-day retention on the ineligible group's workspace. One workspace is ruled out for both groups. It is the Default Workspace, which on the Claude API is open to any user whose organization role permits API access.